Every morning, Kenji's script pastes yesterday's research notes into the opening message for his market-research agent, and every evening it copies the new notes back out. He would prefer that the agent open and update the notes on its own.

With Claude Managed Agents, a memory store covers this. A memory store (`memory_store`, part of the Claude API's beta endpoints) is a named container for agent memories that is scoped to a workspace. To let an agent use one, Kenji attaches the store to a session through `resources[]`. The attachment mounts the store as a directory, and the agent has both read and write access there.

So the step that connects agent and memories happens on the session: the store goes in `resources[]`, and the agent then works with the mounted directory directly.